Everything is installed, and Ingrid, a novelist, wonders how Claude Code will learn that the person messaging the bot is her.

The Discord plugin for Claude Code handles this with pairing. Claude Code must be running with the channel flag:

```sh
claude --channels plugin:discord@claude-plugins-official
```

Ingrid then sends her bot a DM (direct message) on Discord, and the bot replies with a pairing code. Back in the Claude Code session, she enters that code:

```
/discord:access pair <code>
```

Her next DM reaches the assistant. If the bot gives no response to her first message, the thing to check is whether the session is running with `--channels`, since the plugin's server won't connect without it.